**`jq` for reading an assertion's claims**

`jq` can turn the JWT sent in a Workload Identity Federation exchange on Claude Platform into readable JSON. With the token in the shell variable `JWT`, run:

```bash
jq -rR 'split(".")[1] | gsub("-";"+") | gsub("_";"/") | @base64d | fromjson' <<< "$JWT"
```

The output is the payload's claims. Hold them against your issuer and federation rule configuration in this sequence: `iss`, then `aud`, then `sub` and each entry in the rule's `claims` map, then `exp`, `nbf` and `iat`. Finish by checking that the issuer's JWKS, its public key set, is reachable.